Lars, a recruiter, starts Claude on a long job that collects details from many candidate pages, then sits watching it. He worries that opening his email in another tab will interrupt the run or that he'll miss a question.

He doesn't need to watch. Claude in Chrome handles complex, multi-step workflows in the background and keeps working when he switches tabs. The condition is that Chrome stays open, so he shouldn't close the browser while the task is underway.

To avoid checking back repeatedly, Lars enables notifications. He then receives an alert when Claude requires permission or completes a task, and he can spend the time in between on other work. The extension's `notifications` permission, granted at installation, is what lets Claude send these alerts to his computer.